**`get_page_text` and other batch endings**

`get_page_text`, `read_page` and `screenshot` are the observation calls with which supported models such as `claude-opus-5-5` typically finish a batch (several browser calls in one turn) in Claude's browser use tool. Because of that, results need not include a screenshot after every action. Your application may add an observation unasked, for example a fresh screenshot or accessibility tree, as an extra content block, saving a round trip. It belongs on the last result that is not from a tab-management call, since those results must be exactly one `browser_state` block.